# Five things never to do on a self-hosted Claude Managed Agents cluster

These prohibitions apply to the Kubernetes install, and each comes with its context.

**1. Never let the load balancer resend an accepted `POST`.** The TLS load balancer or ingress in front of the `cma-server` Service must not repeat a `POST` once a server has accepted it.

**2. Never rewrite or undersize requests at that layer.** Paths and headers go through unchanged, and bodies up to 32 MiB must be accepted. Users of the Files API need higher limits for uploads.

**3. Never reuse an image tag under `IfNotPresent`.** Setting `image.pullPolicy` to `IfNotPresent` in `cma-values.yaml` lets sandboxes start from images on the nodes, whereas by default they can't start while the registry is down. If you push a new image under an old tag, nodes keep running the old one.

**4. Never put `api.anthropic.com` on the `gateway` host list.** In `egress.mode: gateway`, sandboxes reach only the outside hosts that you list, and they don't need that one. Code holding a Developer API key of its own can send data out through it. Any listed host that accepts uploads, a Git host for example, can receive data as well, so keep the list to what commands need.

**5. Never continue past a failed port forward.** On a new install, the `ant` CLI setup is:

```bash
kubectl -n cma-server port-forward --address 127.0.0.1 svc/cma-server 8400:8400
# in a second terminal
export ANTHROPIC_BASE_URL=http://127.0.0.1:8400
export ANTHROPIC_API_KEY=$(kubectl -n cma-server get secret cma-server-keys -o jsonpath='{.data.CMA_SERVER__API_KEY}' | base64 -d)
```

The first command fails when another program holds the port, and that program could read the keys you send there. Free the port and run it again. Address the server as `127.0.0.1`, not `localhost`. Installs with `earlierNames: true` use different names.